Anthropic's Enterprise Search plugin can search seven kinds of source, and they may be connected in any combination:

- Chat: messages, threads, channels, DMs
- Email: emails, attachments, conversations
- Cloud storage: docs, sheets, slides, PDFs
- Wiki or knowledge base: internal documentation, runbooks
- Project management: tasks, issues, epics, milestones
- CRM: accounts, contacts, opportunities
- Ticketing: support tickets, customer issues

The plugin belongs to the knowledge-work-plugins repository on GitHub.